An energy utility turns Claude's outage summaries into PDFs with a C# formatter that takes the result of `client.Messages.Create()`. The summaries are getting long, so the team wants Claude's output streamed, but it has budgeted a week for rewriting the formatter around a new response shape.

That rewrite isn't needed. Each Anthropic SDK has a message-accumulation helper that collects a stream's events into a complete `Message` object, and this object is identical to what the non-streaming call returns. In C#, the stream comes from `.CreateStreaming()` and the helper is `.Aggregate()`, so the formatter receives the same object as before.

The equivalence holds in the other SDKs too. The accumulated `Message` matches the result of `client.messages.create()`, which is spelled `client.Messages.New()` in Go, `client.messages().create()` in Java and Rust, and `$client->messages->create()` in PHP.